**Two passes for code that skipped Claude Opus 5**

An application that never ran on Claude Opus 5 still goes through the Claude Opus 5 migration steps on its way to Claude Fable 5.2. Those steps are the second pass, applied in full. The first pass covers what is particular to the older model, such as thinking now running on requests that omit the `thinking` field, and it takes precedence wherever the passes differ. This order applies to Claude Opus 4.8, whose ID `claude-opus-4-8` becomes `claude-fable-5-2`. Anything earlier in the Claude Opus line has further work to do as well.